A data cleanup agent batches its configuration changes for the moment its history gets summarized, yet the summarizing step looks oddly expensive. The code applies them on the request that triggers compaction, the Claude API feature that summarizes context past a token threshold. That is one request too early.

Anthropic measured the gap in August 2026 with a triage agent on Claude Sonnet 5 and the 5-minute prompt cache. Sessions switched from low to default effort and added one tool. With both changes on the triggering request, the summarization pass wrote the 81,000-token context to the cache instead of reading it. That pass cost $0.21, against $0.04 when the changes came on the following request. Whole sessions cost $0.92 against $0.75. The fix is to let compaction finish unchanged, then apply the changes together on the next request.